**File policy classes and their import paths**

`BetaLocalFilePolicy` and `BetaNodeFilePolicy` are the file policy classes for the beta browser toolset, one for each Anthropic SDK. A file policy confines where uploads come from and where downloads go.

```python
from anthropic.tools.browser import BetaLocalFilePolicy
```

```typescript
import { BetaNodeFilePolicy } from "@anthropic-ai/sdk/helpers/beta/toolsets/node";
```

The first belongs to the Python SDK and the second to the TypeScript SDK. Either class examines paths on the filesystem of the process that runs the SDK. A browser is protected only if it shares that filesystem; remote and hosted browsers call for a different setup.